**Q: First time tearing down an MCP tunnel in Claude Enterprise. Do I start by shutting down the containers?**

No, the connectors come first. The opening step happens in claude.ai and needs an Owner, meaning someone with the Owner or Primary Owner role. That person goes to **Organization settings > Connectors** (https://claude.ai/admin-settings/connectors) and removes every custom connector whose target is the tunnel domain.

If several custom connectors point at that domain, each of them has to be removed. Stopping the tunnel stack, the software on your cluster or host, is the second step, and it should wait until the connector removal is finished. Archiving the tunnel and deleting the stored credentials follow as steps three and four.